The response to `server/discover` in Model Context Protocol (MCP) specification version 2026-07-28 reports a server's supported protocol versions, capabilities and identity. In this example, the server supports version `2026-07-28`, advertises tools and resources, names itself `ExampleServer` version `1.0.0` inside `_meta`, and supplies `instructions`. The result also carries `resultType`, `ttlMs` and `cacheScope`.

```json
{
  "jsonrpc": "2.0",
  "id": "discover-1",
  "result": {
    "resultType": "complete",
    "supportedVersions": ["2026-07-28"],
    "capabilities": {
      "tools": {},
      "resources": {}
    },
    "_meta": {
      "io.modelcontextprotocol/serverInfo": {
        "name": "ExampleServer",
        "version": "1.0.0"
      }
    },
    "instructions": "This server provides weather and resource utilities.",
    "ttlMs": 3600000,
    "cacheScope": "public"
  }
}
```